A backend developer using Claude Code through Amazon Bedrock has an older tool server running on his own machine. After an update, its first connection was slow and later ones were not, and he wants to know what happened and whether he can keep the old behavior.

Claude Code 2.1.292 changed local (stdio) MCP server connections to negotiate protocol version 2026-07-28 by default on every install, including Bedrock, Vertex and Foundry. The release also handles servers that ignore the newer protocol check: after one slow connect, they are remembered for 7 days and connected the older way without the wait. That matches the single slow start he saw.

To opt out of the new default, he sets:

```
MCP_PROTOCOL_NEGOTIATION=legacy
```